**I signed in with `ant auth login` and my Ruby script picks up the profile fine. I assume the Anthropic SDK keeps that login refreshed for me in the background?**

That assumption is wrong for the Ruby gem. Through at least version 2.22.0 of `anthropic`, the client never renews an `ant auth login` sign-in. `Anthropic::Client.new` can resolve its credentials from the profile that the `ant` CLI created, but renewing that sign-in is something it doesn't do.

Keep this in mind when you decide how a Ruby process, such as one driving Claude Managed Agents sessions, should authenticate. The same argument-free constructor also accepts credentials from two environment variables, `ANTHROPIC_API_KEY` and `ANTHROPIC_AUTH_TOKEN`, so the CLI profile is only one of three options. "At least 2.22.0" means later versions may behave the same way, so don't assume an upgrade adds renewal.